**A deleted Google Sheets chat that is still listed**

A property manager at a real estate firm deletes a chat in the Claude add-in for Google Sheets. The firm's review portal keeps showing it, and the developer searches the JSON for a deletion timestamp to hide it with.

That timestamp does not exist. The portal reads local sessions, the Compliance API records that Claude Enterprise organizations get for conversations on users' machines, and local sessions have no `deleted_at` field. In the Claude add-ins for Google Docs, Google Sheets, and Google Slides, and in Claude for Microsoft 365, deleting a conversation happens only on the client, so the API never reflects it. `GET /v1/compliance/apps/sessions/local` continues to list the session until retention removes it. The portal should label a listed session as retained by Anthropic, not as still visible to the user in the add-in.